**Tool search tool: Fable, Mythos and Haiku models**

Model support for Claude Platform's tool search tool, the feature that loads tool definitions only when they are needed, extends to three families besides Opus and Sonnet.

- Fable: `claude-fable-5-2`, `claude-fable-5-1`, `claude-fable-5`
- Mythos: `claude-mythos-5-2`, `claude-mythos-5-1`, `claude-mythos-5`, `claude-mythos-preview`
- Haiku: `claude-haiku-5-5`, `claude-haiku-4-5-20251001`

In total, three Fable models, four Mythos models and two Haiku models are listed as supported.